# Discouraged and Preferred Wording in the job-post-builder Skill

The Job Post Structure Guide is a reference file in the job-post-builder skill of Anthropic's Small Business plugin. Much of its advice pairs a habit to drop with a replacement.

| Where | Discouraged | Preferred |
|---|---|---|
| Opening Hook (2–3 sentences) | A generic announcement of the vacancy | The why: why the role exists, what problem it solves, or what moment the company is in |
| About the Company (3–4 sentences) | Buzzwords | Brief, honest, specific statements of what the company does, whom it serves and why it matters |
| What You'll Do (4–7 bullets) | What the person will help with; exhaustive laundry lists | Action verbs, what the person will own, only the items that matter most |
| Requirements | "expertise in" | "experience with", where possible |

For the hook, the guide supplies both versions. The bad one reads: "We are looking for an experienced marketing manager." The good one reads: "We're doubling our go-to-market team this year and need someone to own how we show up in enterprise accounts — from first touch through renewal."

The swap to "experience with" is justified on the grounds that the phrase intimidates less while remaining accurate. In the company description, the guide says that a single sentence on a notable milestone such as funding, growth rate or customer names earns trust, if the company has one.

An inclusive language checklist adds further things to avoid: "rockstar", "ninja", "guru" and "hustle culture" signals, gendered language, and unnecessary degree requirements if experience is a valid substitute. The same checklist sets a readability target of 10–12 on the Flesch-Kincaid grade level scale.